The `jwt-claim-enforcer` executor in a Keycloak client profile is used to limit the `platform` claim to `managed_agents`. Only workload authorization grants carry `platform`, so requiring it replaces the `typ` check that Keycloak does not perform on grants from a self-hosted Claude Managed Agents deployment. The profile is applied through a client policy whose `identity-provider-alias` condition lists the deployment's identity provider.